The same kind of error keeps showing up in a crossword-clue generator after its move to a newer Claude model. The developer has reworded the instructions, added examples and restructured the whole prompt, and the eval still flags the same cases. She assumes the right phrasing exists and she has not found it yet.

It may not exist. In measured cost-reduction searches on Claude models, one newer model's failure mode was not prompt-addressable at all. That finding concerns one model on benchmark evals, so it shows that such failures occur without proving that hers is one, and only her own eval can settle it. It also supports the order of an eval-driven cost search: compare model and effort combinations, freeze the model, and only then hillclimb the prompt through measured rounds of edits.